**Q: I've been burned before by reference material going stale. My guess is that I shouldn't trust Zoom Video SDK names without checking them against current documentation before shipping a Windows build. Does the Zoom plugin agree?**

It does. The Video SDK Windows preflight runbook in the partner-built Zoom plugin (anthropics/knowledge-work-plugins) warns: "SDK/API names can drift by version; validate current names against docs/raw-docs before release." It lists official docs at https://developers.zoom.us/docs/video-sdk/windows/ and https://marketplacefront.zoom.us/sdk/custom/windows/, and raw docs in the repo at `raw-docs/developers.zoom.us/docs/video-sdk/windows/` and `raw-docs/marketplacefront.zoom.us/sdk/video-sdk/windows/`. Validate the names your integration uses against those before you release.